**Q: What do I configure on Zoom's side before webhook events start arriving?**

The Zoom plugin for Claude describes a one-time setup phase for its REST API + webhooks pattern, in the guide "Retrieve Meeting Details and Subscribe to Events". The work happens in the Zoom Marketplace portal, where you configure Event Subscriptions. That involves three things: subscribing to the events you want, such as `meeting.started` and `meeting.ended`; providing the URL of your webhook endpoint, where Zoom will send those events; and getting the webhook secret token. The subscription is account-level and covers all meetings in the account.